A backend engineer at a podcast company wants to check endpoint details against Zoom's own specification, and he also needs the root address that every request path is attached to. Both answers sit in the AI Services reference of the Zoom plugin, a partner-built Claude plugin in Anthropic's knowledge-work-plugins repository.

Under its "Canonical Source" heading, that reference names the OpenAPI JSON for the Zoom AI Services API as https://developers.zoom.us/api-hub/ai-services/methods/endpoints.json. This is the Zoom API Hub document that the reference mirrors. The base URL it gives is `https://api.zoom.us/v2`. He joins that base to any listed path to form a full address. For listing batch jobs, the result looks like this:

```
GET https://api.zoom.us/v2/aiservices/scribe/jobs
```